**Four named values, and possibly others**

`auto_install`, `available`, `not_available` and `required` are the four named settings that an organization or an RBAC Group can hold for a Plugin in the Claude API's Plugins API (Claude Enterprise only). Code that parses List Plugin Installation Settings responses should allow for other strings, because a stored value the API has no name for yet comes back unchanged. The field carrying this value in each installation setting is `installation_preference`.